The Grasp connector for Claude, a private-market research connector in the Claude marketplace, provides five tools for building and changing tables:

- `grasp_create_table`
- `grasp_import_table`
- `grasp_compose_table`
- `grasp_update_table`
- `grasp_add_research_column`

Four of the names end in `_table` and carry the verbs create, import, compose and update. The fifth, `grasp_add_research_column`, names a research column instead of a whole table.